JSON from the National Weather Service API is decoded in the Go Model Context Protocol (MCP) weather server by structs that carry `json` tags and no `jsonschema` tags. An alert's event, areaDesc, severity, description and instruction land in `AlertProperties`, inside `AlertFeature`, inside `AlertsResponse`. The forecast URL lands in `PointsResponse`, and forecast periods fill `ForecastPeriod` values within `ForecastResponse`:

```go
type PointsResponse struct {
	Properties struct {
		Forecast string `json:"forecast"`
	} `json:"properties"`
}

type ForecastResponse struct {
	Properties struct {
		Periods []ForecastPeriod `json:"periods"`
	} `json:"properties"`
}

type ForecastPeriod struct {
	Name             string `json:"name"`
	Temperature      int    `json:"temperature"`
	TemperatureUnit  string `json:"temperatureUnit"`
	WindSpeed        string `json:"windSpeed"`
	WindDirection    string `json:"windDirection"`
	DetailedForecast string `json:"detailedForecast"`
}
```